Opening one ecosystem test project of the Anthropic SDK for TypeScript in her editor, Hana finds that its import of the common test cases points at a folder that is not there.

The folder is `./shared/`, and it normally appears only at run time: the runner copies `shared/` into each project's temp copy under that name. Inside project directories it is git-ignored. To work on a project in place, Hana copies or symlinks `shared/` into the project directory herself.

Two conventions depend on that location. A project imports the cases, the SDK calls that every project runs, from `./shared/cases`. It also adds its `shared` directory to the tsconfig `include`, so that `shared/type-tests.ts`, the file of `@ts-expect-error` checks, is checked too.